After upgrading the sandbox on her Windows laptop, a data analyst wonders whether folders the new release no longer exposes are still open to her agent's commands.

Anthropic Sandbox Runtime (Windows alpha) handles this by itself. When a release narrows the list of readable profile paths and her grant was made with an older list on the same profile, `initialize()` runs the grant again before the session starts, as her and without a prompt. The same happens when a grant's own run was cut short. Entries that left the list are removed, along with what they passed down to everything beneath them and any empty directories the grant created for them.

Four cases are never applied automatically and reject with `profile_grant_outdated`: a list that widens what is readable, a grant for another profile, a removal that was cut short, and a record newer than the release.